**Q: Our maintenance is all reactive. Pages get missed overnight and post-mortem action items die in the backlog. What does the AI-native SDLC playbook actually change about that?**

Stage 6 of Claude Academy's playbook changes who starts the work. Traditionally every ticket or incident waits on a person, so a 3 a.m. alert can be missed, a ticket can sit until someone picks it up, and post-mortem actions may never reach the codebase if another fire starts first.

In the AI-native version, a trigger invokes Claude with no person in the path. It can be a control-band breach (a metric leaving its normal range), a ticket, a channel message or a schedule. Claude diagnoses, acts only through gated routes, and writes its findings as intent.md, which goes through the usual stages. Your team triages and reviews.